**Linked Billing Beta Terms and customer-directed usage**

You accept the Linked Billing Beta Terms at the moment you create your Claude Platform OAuth app. Linked billing, the beta feature they cover, permits charging a customer only for usage that the customer directs you to make: the Claude usage that they and their users cause in your product. Your own usage, such as testing, evaluations, or work for other customers, must not be billed to them. Since the Claude API has no way to check this, the responsibility rests with you as the app operator.